**`otlpResourceAttributes` and tags**

`otlpResourceAttributes` is a configuration key of Claude Desktop on third-party (3P) that adds attributes to the telemetry the app exports to your OpenTelemetry collector. Tags are the second way to add attributes: you define them, and users fill them in. Tags also serve cost reporting, because they let you see costs by a label of your own definition, such as a client.